# Troubleshooting: a skill won't go away in claude.ai or the Claude desktop app

Skills are directories of instructions, scripts, and resources that Claude loads for specific tasks. The normal way to remove one is to open it from your skills list, open the menu at the top of its page, select **Remove** or **Delete**, and confirm in the dialog. In the desktop app, the list is under **Customize** > **Skills**, or under **Plugins** when the sidebar shows that instead.

**Symptom: you removed the skill, but it is still listed.**
Check whether someone shared it directly with you. For a directly shared skill, removal only turns it off. The skill stays in the list so that you can turn it back on.

**Symptom: the menu shows Disable where you expected Remove.**
On the **Plugins** page, a skill that someone shared directly with you has **Disable** in place of **Remove** while it is on. A skill you created or uploaded has two options there while it is on. **Disable** turns it off, and **Delete** deletes it, including for anyone you shared it with.

**Symptom: you can't remove the skill at all.**
There are two causes to check.

- The skill is part of an installed plugin. A plugin is a package of several skills plus connectors, commands, and agents that you add as one unit. Its skills can't be removed individually. They turn on and off with the plugin, and you manage them from the plugin's page.
- Your organization requires or manages the skill, which also blocks removal.